After a full cost review of a nightly job that categorizes farm-equipment manuals with the Claude API, the analyst feels awkward. The job already runs through the Batch API, its cache reads well, and its outputs are short. She considers recommending a smaller model just to have something to show.

The `/claude-api cost-optimize` workflow tells her not to. When no lever clears the ranking floor, the minimum a cost lever must meet to be worth listing, the changes deliverable is "no changes recommended". That counts as a successful outcome and is stated plainly. Manufacturing a lever carries risk: a model or `effort` change trades away capability, and a cheaper model that fails still bills its tokens and then the retry. Her report still includes the cost profile and the levers skipped, with reasons.